**Since Anthropic operates Claude Platform on AWS, do we have to drop IAM roles and hand out API keys when we migrate off Amazon Bedrock?**

No. AWS IAM with SigV4 is still an authentication method on Claude Platform on AWS, so IAM-signed requests remain an option, with an API key as the alternative.

The signing method carries over, but its details change. The SigV4 service name becomes `aws-external-anthropic` in place of `bedrock` or `bedrock-mantle`, and the base URL becomes `aws-external-anthropic.{region}.api.aws`. Your principals need IAM permissions in the `aws-external-anthropic` namespace, along with `sts:GetWebIdentityToken` and `sts:TagGetWebIdentityToken`. Enable outbound web identity federation once for each AWS account that is new to the platform.